A platform engineer is told that a new tool will read a few hundred received contracts in parallel. Because contract text is untrusted input, he asks what actually does the reading and whether its output gets the same checks as everything else.

In the Contract Reasoning skill of Anthropic's experimental Claude for Healthcare plugin, the script `sweep.mjs` does this pass, called the sweep. It runs one toolless `claude -p` extraction per document. Each is a one-shot session spawned with every tool disabled (`--disallowed-tools "*"`), so it can emit findings and nothing else.

The rows it produces are verified through the engine, the plugin's local MCP server, exactly like rows written by reader agents, the subagents that handle leftover documents. A quote that isn't verbatim in the document is refused at insert.